**Stage times that go straight to the big screen**

A music festival converts artists' booking emails into JSON set times and pushes them to displays around the grounds. The developer uses structured outputs, which has responses follow a supplied schema, and passes each reply directly to the parser.

On Claude Sonnet 5.6, that pipeline needs a gate. In rare cases a response doesn't match the schema, and it can then carry the stop reason `schema_enforcement_failed`, which Claude Sonnet 5.5 doesn't return. The same applies to strict tool use. On Amazon Bedrock the mismatch arrives as an error instead of this stop reason.

The order of operations becomes: read the stop reason, handle the failure if there is one, and only then parse the JSON or run the strict tool call. For the festival, a failed reply goes to a staff review queue instead of the displays.